Tomás, a high school band teacher, wants Claude to look up real products for his father's birthday. A colleague told him to switch on web search first, yet he has looked around and can't find the switch anywhere. The likely explanation is that he has the new Claude experience, which has no web search toggle. There, Claude searches the web on its own whenever a search would help. Tomás has nothing to enable and can simply make his request, for example: "Search the web for grilling spice rubs with good reviews that I can pick up near me this week." Searching lets Claude find specific products, check local store availability, and suggest ideas based on current trends and reviews. His colleague's advice to enable Web Search applies outside the new experience.